An administrator holding only an Admin API key cannot archive a federation issuer (a registered external OIDC identity provider) through the Claude API, because that credential type is refused. The accepted credential is an OAuth access token scoped to `org:admin`, which comes either from `ant auth login --scope org:admin` or from a workload identity federation rule. That requirement applies to the Archive Federation Issuer endpoint, `POST /v1/organizations/federation_issuers/{federation_issuer_id}/archive`.